**Worked Example: Reviewing Startup Order in an Android Zoom Meeting SDK App**

Suppose a developer's Android app fails before a Zoom meeting ever opens, and she reviews her startup logic against the Meeting SDK lifecycle guide in the Zoom plugin for Claude.

She begins at launch. The guide's first step pairs app boot with a permissions precheck covering camera, microphone and notifications as needed, and it places that check ahead of SDK initialization. She confirms that her app does the precheck first and then runs its `InitSDK`-style flow in the Android layer.

Next she looks at authentication for SDK access. In the guide's order this happens after the SDK is initialized and before the app sends its join/start meeting request. It takes either non-login/API user paths or a signed flow, and her app uses the signed flow.

With the order confirmed, she turns to the guide's four failure domains: initialization errors, auth/signature mismatches, join/start parameter mismatches and device/media state mismatches. She works through the first two.

For initialization errors, the listed causes are SDK state, app config and package conflicts. She inspects each one and finds nothing wrong. For auth/signature mismatches, the listed causes are an expired token, a role mismatch and a malformed payload. Here she discovers that her token has expired, which places the bug in the auth/signature domain. Had that list also come up clean, the join/start parameter and device/media state domains would have remained for her to check.